Microsoft Graph consent for Claude for Outlook is a tenant approval that is needed only when deploying the Outlook manifest. The claude-for-msft-365-install plugin treats it as separate from the consent tied to `entra_sso`, the manifest setting for Entra single sign-on. It is required even if `entra_sso` is off. If it hasn't been granted, every user hits a "Need admin approval" wall the first time Claude tries to read mail.